A demand generation specialist once sent cold emails to existing clients and a few coworkers, and she does not want a repeat. For filter runs, where the audience comes from a segment, filter or signal, the Common Room plugin's contact-actions skill tells Claude to add four exclusions unless the seller says otherwise, and to list the ones it added. Customers are removed for net-new outreach. Teammates are removed. Unreachable contacts are dropped, meaning those without the email a sequence needs or the phone number a call list needs. Contacts sent to a sequence in the last 30 days are excluded where the workspace exposes that as a filter. If an exclusion can't be expressed as a filter in her workspace, Claude is to say so instead of skipping it silently.